**Blank output from the connection check on a Claude Enterprise MCP tunnel. Broken install, or am I impatient?**

Possibly impatient. The check searches the `tunnel-client` log for `relay authenticated`, the line showing that Anthropic accepted your connect token. If there are no log lines in the first seconds, run the search again. What you do next depends on the result:

- If `relay authenticated` still doesn't appear, follow the troubleshooting case for a tunnel client that never connects.
- If the lines appear but one of your route names is missing from them, add that route.

These cases are the same on Helm and Docker Compose. A research preview tunnel must be on release 3.0.0 or later for them to apply.